An agent that tries to connect to a local database server in a fresh Claude Managed Agents (beta) `cloud` sandbox finds none running. The software is there, but the servers have to be started first. This holds for both PostgreSQL 16, whose client is `psql`, and Redis 7, whose client is `redis-cli`. A third database option comes through language bindings: SQLite, which Python code uses through its `sqlite3` module.